Nobody at a ticket-resale marketplace has time to write a monitoring service, yet the head of engineering wants an alert when Claude API spending jumps, and would like costs tied to Jira work.

Observability partners offer ready-to-use integrations that monitor Claude API usage and cost without custom code, providing dashboards, alerting and analytics:

* **CloudZero:** cloud intelligence platform for tracking and forecasting costs
* **Datadog:** LLM Observability with automatic tracing and monitoring
* **Grafana Cloud:** agentless integration with out-of-the-box dashboards and alerts
* **Harness:** FinOps platform for cloud and AI cost management
* **Honeycomb:** advanced querying and visualization through OpenTelemetry
* **Tempo:** usage and cost attribution to Jira work items
* **Vantage:** FinOps platform for LLM cost and usage observability

For this marketplace, Grafana Cloud's out-of-the-box alerts fit the first request, and Tempo fits the second.